A client calls an employment lawyer about hiring its first staff in another country, and he needs to decide how to categorize the engagement when he sets it up in Claude. The intake interview of the matter-workspace skill, part of the employment-legal plugin in Anthropic's claude-for-legal repository, asks for a matter type when he runs `/employment-legal:matter-workspace new <slug>`. The skill tells Claude to read the plugin's practice profile for typical categories, and for employment-legal it lists nine:

```
hire | termination | investigation | leave | accommodation | classification | country expansion | policy project | other
```

His engagement could go under country expansion. A handbook rewrite for another client might be a policy project, and work that matches none of the eight named categories can go under other. The chosen type is recorded in the matter's `matter.md` file along with the client, counterparty, key facts and overrides.